When Claude Code wrongly claims "Fast mode has been disabled by your organization", the remedy is to bypass the availability check altogether. The false message comes from a proxy replying to the check with its own page, or from using only `ANTHROPIC_AUTH_TOKEN` behind a gateway with no claude.ai login, no API key and no successful check cached. Setting `CLAUDE_CODE_SKIP_FAST_MODE_NETWORK_ERRORS` won't help in these two situations. The variable that skips the check, without changing what the API itself permits, is this one:

```bash
export CLAUDE_CODE_SKIP_FAST_MODE_ORG_CHECK=1
```